A company owes the sellers of a business extra payments if certain targets are met. The controller asks the legal team who is responsible for those payments and which other contract dates are being watched.

The tracker file of the integration-management skill (corporate-legal plugin, Anthropic's anthropics/claude-for-legal repository) answers both in its `pa_dates` block, where PA means purchase agreement. It records the Required Consents deadline, rep survival expiry, escrow release and earn-out milestones:

```yaml
pa_dates:
  required_consents_deadline: "[YYYY-MM-DD — extract from PA]"
  rep_survival_expires: "[YYYY-MM-DD]"
  escrow_release: "[YYYY-MM-DD or null]"
  earnout_milestones:
    - description: "[milestone]"
      measurement_date: "[YYYY-MM-DD]"
      payment_date: "[YYYY-MM-DD]"
      owner: "finance"   # always finance — legal tracks date only
```

Each earn-out milestone carries a measurement date and a payment date. Its owner is always finance, so the controller's side holds it, and legal tracks only the date.